Numbering a list as I, II, III in the `docx` library calls for `UPPER_ROMAN`; a, b, c calls for `LOWER_LETTER`; and 1, 2, 3 calls for `DECIMAL`. A dashed underline is `DASH`, while a dashed border is `DASHED`. Underlines can also be `SINGLE`, `DOUBLE` or `WAVY`, and borders can also be `SINGLE`, `DOUBLE` or `DOTTED`. These names come from the quick reference in the DOCX Library Tutorial (`docx-js.md`) of Anthropic's resume-generator demo in claude-agent-sdk-demos.